**Q: I planned to call `ant beta:sessions connect` from a shell script to drive my Claude Managed Agents session. That should work, shouldn't it?**

A: It won't, because that command needs a real terminal. Available in `ant` 1.32.0 or later, it attaches an interactive terminal to a session:

```bash
ant beta:sessions connect <session_id>
```

Once attached, a person can follow the session live, send messages, interrupt it, and allow or deny tool calls that are waiting. Adding `--web` opens the Console session viewer from a local server instead. Scripts use `ant beta:sessions:events stream` to read a session's events and the matching `send` command to send them.